`allowedHosts` and `AllowedHosts` are SDK spellings of the `allowed_hosts` list in Claude Managed Agents (beta), the list of hosts that applies when an environment uses `limited` networking. The Java and PHP SDKs use `allowedHosts`, with a lowercase first letter. The C# and Go SDKs use `AllowedHosts`, with an uppercase first letter. Under either spelling, the list also applies to the web search and web fetch tools.